Editing limits by hand in the Claude Console doesn't suit a pipeline that provisions workspaces automatically. Such a pipeline can set a workspace's rate limits and later clear them from code. It can also fetch the organization and workspace figures that a person would otherwise look up on the Console's Rate limits page (`platform.claude.com/spending/rate-limits`). All of this is done through the Rate Limits API, a group of Admin API endpoints.